**Q: I'm setting up a few Claude Code subagents and can't decide between haiku, sonnet and opus. What does the claude-automation-recommender skill advise?**

That skill, in Anthropic's claude-code-setup plugin, has a model selection guide in its `subagent-templates.md` file. The guide names the three models without version numbers and gives each a use and a trade-off.

It recommends sonnet as the default, calling it balanced and suited to most review and analysis tasks. For simple, repetitive checks it suggests haiku, which it describes as fast and cheap but less thorough. For complex migrations and architecture it suggests opus, which it describes as thorough but slower and more expensive. The skill's own templates follow this pattern: seven use sonnet, and migration-helper uses opus.